**`attestation_not_enabled` and the other manual statuses**

`attestation_not_enabled` is the `status` that the Claude Compliance API Security posture endpoint gives a manual control to which nobody can attest. Its `rating` is `not_attested`, but the Security posture page labels it Descriptive instead of Not attested. The status `not_attested` has the same rating and means that no attestation is in effect. Two more manual statuses are rated `passed`: `attested_completed`, for a Completed (`completed`) attestation in effect, and `attested_accepted_risk`, for an Accepted risk (`accepted_risk`) attestation in effect.